**Q: I set up the local Microsoft 365 connector in Claude Desktop's configuration window and clicked Save Changes. I thought saving pushed it to everyone, but nobody has it.**

Saving deploys the configuration only in the Enterprise Admin Console, where selecting **Save changes** is the deployment step. The in-app configuration window of Claude Desktop on 3P needs one more action from you.

In that window, select **Test this connection** to verify that the local Microsoft 365 server starts and lists its tools, then select **Save Changes**, and then deploy the configuration through your device-management tool. Once it is deployed, users see the connector on the **Plugins** page under **From your organization**.